A museum audio-guide service shares one Claude API client across its Python backend. One call, a short greeting shown when a visitor scans a ticket, should give up quickly and try again more often. The developer's workaround is to build a second client just for that greeting.

The Anthropic Python SDK offers `with_options()` for this. It overrides client settings for a single call without mutating the client:

```python
client.with_options(timeout=5.0, max_retries=5).messages.create(
    model="claude-opus-5-6",
    max_tokens=1024,
    messages=[{"role": "user", "content": "Hello"}],
)
```

Here the request to `claude-opus-5-6` runs with a 5-second timeout and up to 5 retries. Later calls made through `client` keep whatever the shared client was configured with. If nothing was set, that means the SDK defaults of a 10-minute timeout and 2 retries. The second client can be deleted.